**Q: Are there settings for individual browser actions in the Messages API, and what are those objects called?**

The Claude Messages API defines a config override object per action in the browser toolset. `BrowserHoverConfig` holds the config overrides for `hover`, `BrowserJavaScriptExecConfig` holds those for `javascript_exec`, and `BrowserKeyConfig` holds those for `key`. Other actions follow the same naming, for example `BrowserHoldKeyConfig` for `hold_key`. These config types are separate from each action's input type: `BrowserKeyInput` describes what one `key` call should press, while `BrowserKeyConfig` is the object for that action's config overrides.